The stargazing planner an astronomy club built can no longer open a dark-sky map site, and its developer finds nothing wrong in the agent's own settings. In Claude Managed Agents (beta header `managed-agents-2026-04-01`), three separate things can narrow what the `web_search` and `web_fetch` tools reach, so there are three places to look:

1. **Organization settings** on the Capabilities page of the Claude Console, where an administrator can turn either tool off or restrict its domains.
2. **The environment's `allowed_hosts`**, which counts only for a cloud environment with `limited` networking. Self-hosted environments and `unrestricted` networking do not limit these tools.
3. **The agent's per-tool lists**: `allowed_domains` or `blocked_domains` on the `web_search` and `web_fetch` entries of the agent toolset.

The developer has ruled out only the third, and should next check the Capabilities page and the environment's networking mode.